# Configuration review: tightening approvals in Claude Desktop on 3P

The proposed change to the managed configuration, for devices on Claude Desktop 20.24353.0:

```json
{
  "mcpFileUploadsEnabled": true,
  "mcpPersistentAlwaysAllowEnabled": false
}
```

The author wants to remove **Always allow** from widget prompts, keep nightly scheduled uploads to a managed MCP server working, and disable the Google Drive and Gmail audience check in the console's tool picker.

**Widget prompts: approved.** Since 20.12914.0, the question shown when an MCP App widget sends Claude a message in a chat or task offers **Always allow**. Choosing it makes Claude act on that widget's messages without a click in every open chat, task, and Code session, and a choice made in a Code session before the update carries into chats and tasks. Your `false` removes the option, as would `mcpWriteToolsAlwaysAllowEnabled` set to `false`.

**Scheduled uploads: change needed.** `mcpScheduledTaskApprovalLifetimeDays` is unset, so users approve by asking Claude to exchange a file with the server in a task or local Code session. Your `false` ends that approval with the session, leaving unattended runs unable to exchange files. Add:

```json
{
  "mcpScheduledTaskApprovalLifetimeDays": 30
}
```

Each user then starts a run of the scheduled task and approves there. The approval holds for that task alone, for 30 days, despite the `false`; other sessions' approvals don't count. Any value of `1` or more also lets users save scheduled-task approvals for other connector tools and for deleting files in a folder.

**Audience check: wrong route.** Neither the Enterprise Admin Console's picker nor the in-app configuration window's lists `mcp__mcp-registry__audience_information`. Add it to `disabledBuiltinTools` and import the full configuration as JSON. A console import replaces the configuration, so begin from the current one.